# Worked example: a Team table row with a download but no usage

An administrator of a Claude Desktop third-party (Desktop 3P) deployment opens the **Desktop usage** page in the Enterprise Admin Console and picks a period at the top. Dana, a developer, has a row in the **Team** table with a recent settings download but no sessions.

**Why Dana has a row.** The table lists each member who either reported usage or downloaded the organization's settings in Claude Code during the chosen period. A row shows name, email, sessions, tokens, last active day and last settings download.

**Where the download came from.** Dana runs Claude Code in a terminal. Outside Claude Desktop, in a terminal, an IDE or a script, Claude Code downloads the organization's settings at sign-in, at each start, and every hour while a session is open. Anthropic recorded Dana's downloads because the **Report desktop usage to this organization** switch is on and the organization allows Dana to sign in from Claude Code. The records show in the **Claude Code in terminals and IDEs** column and in the table's CSV file.

**Why there are no sessions.** The page's session and token counts don't include Claude Code outside Claude Desktop. Activity labeled **Claude Code** on the page comes from the Code tab of the desktop app.

**Reading the time.** Download times are in the browser's time zone, while all other days on the page are in UTC.

**What the administrator can conclude.** Dana's Claude Code received the settings. The record doesn't show that the settings apply on her computer or that a hook ran, so those need a separate check.